Stored credential values travel over plain HTTP on one listener of a self-hosted Claude Managed Agents server, so access to it must be limited to a single client. The listener uses port 8410 on all interfaces, demands the gateway's key and is not open by default. It exists for the egress gateway, an optional proxy that stands between sandboxes and the internet. If you deploy with the server Helm chart or the Compose stack, only the gateway is let through. Deployments built differently need the same limit, which you must add.